`phone:write`, a Zoom classic OAuth scope, is associated with the APIs that set up a user's number, plan and profile. The Zoom plugin for Claude (anthropics/knowledge-work-plugins) lists under it "Assign a phone number to a user" and "Unassign a phone number". For calling plans it lists "Assign calling plan to a user", "Update user's calling plan" and "Unassign user's calling plan". It also lists "Update a user's profile" and "Update a user's profile settings", along with the APIs that add, update or delete a user's shared access setting.